Warm or cold, in the `Prompt cache (main)` line of Claude Code's `/usage` (v2.1.251 or later), tells whether the cached prefix is still within its cache lifetime and shows the TTL in effect:

```text
warm (1h TTL, last activity 40s ago)
```

For a cold cache, the line shows how long the session has been idle. When no response has reported cache tokens, the line ends with `no prompt caching reported by the API` instead.